**I've been hunting through my OAuth app in Zoom Marketplace for the value to put in `ZVA_KB_ID`, the variable from the Zoom plugin's virtual-agent skill. It should be there with the app credentials, shouldn't it?**

That is the wrong place to look. The knowledge base (KB) ID is found in the Knowledge Base settings in Zoom's AI Management. The OAuth app in Marketplace is where the Marketplace app credentials come from.

In the virtual-agent skill of the partner-built Zoom plugin, kept in Anthropic's knowledge-work-plugins repository, `ZVA_KB_ID` is the knowledge base ID used for custom API sync. The skill's environment-variables reference places it in the Knowledge Base API Automation group, together with the Server-to-Server OAuth variables.